The owner of a small machine shop is about to approve a way of linking his job-tracking software to Claude. He wants the downsides before he agrees, including what will go wrong a year from now.

The `custom-connector` skill in the Claude for Manufacturing plugin is written to give him that. It works down an access ladder of seven ways to reach a system, from a vendor's own MCP server to a scheduled export, and at every rung it tells Claude to state three things plainly: what the customer gets, what it costs, and how it will eventually break. The last point also closes the skill's quick-start workflow, whose final line reads "Say how it will break, while the customer is still listening." Whichever rung his software lands on, the owner hears the benefit, the cost and the eventual failure.